**If `safety_flagged` is missing from a downtime record in breakdown-to-next-report, that just means no safety issue, right?**

That reading is mistaken. In the downtime record that this Claude for Manufacturing skill passes from `breakdown-diagnosis` to `daily-production-report`, `safety_flagged` is a required field. When a value is absent anyway, it is treated as unknown rather than false, so an empty field is never taken as a statement that the failure was free of safety implications. The skill names it as one of two fields that carry weight across the handoff, the other being `duration_minutes`. It also has a broader rule that any safety implication surfaces first, before any diagnosis.